Seasonal staff come and go at the forestry office where Hana administers Claude. Their accounts were never part of the agency's staff directory, and she wants to switch one off in autumn and back on when the same person returns in spring.

Claude for Government has controls for this on the **Users** page. Release 2026.11.24.1 added **Deactivate** and **Reactivate** to the menu on each card of that page, for accounts that the directory doesn't manage. Hana finds the departing worker's card, opens its menu, and chooses **Deactivate**. In spring she opens the same card's menu and chooses **Reactivate**. The condition matters for the rest of her roster: these menu items were added for accounts outside directory management, so they aren't the route for permanent employees whose accounts the directory does manage.